**Q: I've used Claude Cowork for a few tasks and I'd like more say over when it checks in with me. Is there a setting for that, and where is it hiding?**

The setting is the approval mode. It controls when Claude asks you before taking an action in a Cowork session, such as using a connector. On accounts where the message box shows **Chat** and **Cowork** as separate options, you select the mode from the picker below the message box. Hover over any mode in that menu to read its description before choosing.

If you're on a Team or Enterprise plan and see no picker, your admin's settings may be the reason. The picker doesn't appear when neither **Automatically approve** nor **Skip all approvals** is available to you.